**Allowing edits to `.claude` or `~/.claude` for a Claude Code session**

Permission to edit files in a project's `.claude` folder (or `~/.claude`) can be granted in Claude Code for the length of a session. On September 8, 2026, Claude Code 2.1.265 rewrote the text of the choice that grants it, so that the text matches the real effect. The choice in question is the `.claude` folder permission option.